The `auth` object of an `oauth2_jwt_bearer` credential in the Claude Tag API (beta, Claude Enterprise only) has four required fields beside `type`. `private_key` is secret and holds an unencrypted RSA private key in PEM format. `token_endpoint` is the HTTPS URL that exchanges the JSON Web Token (JWT), and it can't have an IP address, username, query, or fragment. `issuer` sets the `iss` claim and `audience` sets the `aud` claim. Three fields are optional: `subject` for the `sub` claim, `scope` for the `scope` claim, and `jwt_lifetime_seconds`, an integer that defaults to 300.